At a company that sells scheduling software to dance studios, an engineer with the `developer` role is told to automate some Claude organization chores. He hopes his own personal key will give a script more reach than his account has.

It won't. The Admin API does accept a personal key or a service account key that is scoped to the organization, but such a key has exactly the permissions of the account it is linked to. In a Claude Console organization, `developer` means using the playground and managing API keys, without managing users.

The other two credentials depend on the admin role. Only organization members who hold it can provision a Console Admin API key (the kind starting with `sk-ant-admin...`). A user also needs the admin role to obtain an access token with the `org:admin` scope. For anything beyond his role's permissions, the engineer has to involve an admin.